Suppose a pull request to the `ant` CLI adds a public option and its description never lists it. A reviewer reports that as Important, and the same holds for an unlisted new public name or parameter. If behavior changes even with the pull request's feature switched off, that gets the Important label too. So does code that breaks a rule in the repository's `CLAUDE.md`, where the report has to quote the rule. These instructions come from REVIEW.md in anthropics/anthropic-cli.